**Our NDA review Project in Claude is configured. The standards guide came straight from our playbook, so we can roll it out without testing, right?**

Calibrate it first. Before going live, take 3-5 NDAs that your associates have already reviewed and run them through the Project. Compare Claude's comments with how the associates handled the same documents. Look for places where Claude misses nuance or applies the wrong severity level, then refine the Project's custom instructions to address them. Since the same setup drives every later review, ten minutes of calibration prevents hundreds of inconsistent ones.